Kwame's engineering team hosts several tools on one server, `tools.example.com`. His token is meant for the metrics and dashboard tools only, and he does not want it attached to calls to the other tools on that host.

The `path_prefixes` field of a Claude Tag Bundle credential handles this. A Bundle credential is a secret that Claude Tag adds to a session's requests to an outside service, created through the beta Claude API endpoint `POST /v1/organizations/claude_tag/bundles/{bundle_id}/credentials`. The optional `path_prefixes` lists the starts of the paths to send it to. It takes up to 8 entries of up to 128 bytes each, and every entry must start with `/`.

```json
"allowed_hosts": ["tools.example.com"],
"path_prefixes": ["/metrics", "/dashboards"]
```

Kwame must actually fill the list in: null or an empty list allows every path on the allowed hosts.